A newsroom's operations editor, Priya, approves the Claude tools that reporters build for each other. Her habit is to email each author asking for the files and a list of changes since last time.

Those emails are unnecessary for skill and plugin submissions in a Claude Team or Enterprise organization. The "Requests" tab in Organization settings > Plugins & skills lists each submission with who sent it, whether it is a skill or a plugin, its security scan result and its status.

Opening a request gives Priya the detail:

- how the item will be offered
- the scan result
- every file
- for an update, what changed since the currently published version
- up to three possible duplicates, if any, each with a reason and a link

Automatic scanning applies to Enterprise plans that have Skill and plugin security scanning enabled.